**A conversation about moving everything to the smallest Claude model**

*Junior engineer:* Our Claude API bill is high. Can I point every call at the smallest model?

*Senior engineer:* Which free wins are in place? I mean the changes that cut spend without touching quality: prompt caching, trimming input and output tokens, loop hygiene and batch processing. Effort and budget tuning come next. The model goes last because it caps how intelligent the system can be.

*Junior:* Is that order absolute?

*Senior:* An eval changes it. With a scored test set you can hillclimb, keeping or reverting one change at a time, and try model and effort together early. The eval can show a stronger model at lower effort to be the cheaper option. Without one that case is invisible, and swapping models is your riskiest move.

*Junior:* We have an eval. I tried a few ordinary requests and the smallest model seemed fine.

*Senior:* Ordinary requests make every model look similar. Test the hardest tenth, since the failures there set the bill. In Anthropic's runs, the smallest model answered knowledge questions at a fraction of the per-question cost of the model one tier below Claude Fable 5.1, with markedly lower accuracy. Our high-volume jobs with checkable outputs are candidates. The long agentic loop is not.

*Junior:* How do I find the right tier for the loop?

*Senior:* Sweep effort on today's model. If `low` passes, go down exactly one tier, start from that tier's default effort and sweep down again, one notch per step. Don't hardcode a level, because defaults and supported ranges vary by model. A tier lacking `effort` support is tested at its single default only. When no cheaper tier is left, say that the lever is used up.